Two teammates on a code-review bot disagree. One needs predictable cost and wait time per review; the other dislikes the idea of advice stopping mid-thought. The bot uses the advisor tool (beta, type `advisor_20260301`) on the Claude Messages API, where an executor model consults a higher-intelligence advisor model.

Each concern maps to a control. Setting `max_tokens` on the advisor tool definition (2048 is the recommended start) is a hard ceiling, suited to a guaranteed bound on cost or latency. A brevity line in the user message is a soft request, which leans the advisor toward short answers without risking an abrupt cut:

```text
(Advisor: please keep your guidance under 80 words. I need a focused starting point, not a comprehensive plan.)
```

The two can be used together, giving this team a nudge toward brevity along with a fixed upper limit per call.